**Where is the notifications walkthrough, and how long does it take?**

*Question:* I've worked with the Model Context Protocol (MCP) for a while and only want the walkthrough on notifications from Claude Academy's advanced course. How far in is it, and how much time should I set aside?

*Answer:* Look for the lesson titled "Notifications walkthrough" in "Model Context Protocol: Advanced Topics". It is lesson 4 of 11, and Claude Academy lists it at 15 minutes. The lesson right before it is "Log and progress notifications", which covers the same topic, and the lesson right after it is "Roots". In the course outline, all three sit in the first part, "Core MCP features".